`MeetingServiceEventListener` in the Zoom plugin's Meeting SDK Linux reference (partner-built, anthropics/knowledge-work-plugins) acts only on meeting status changes, yet it overrides four more `IMeetingServiceEvent` methods with empty bodies. They cover statistics warnings, meeting parameters, suspended participant activities and a change in whether AI Companion is active.

```cpp
void onMeetingStatisticsWarningNotification(StatisticsWarningType type) override {}
void onMeetingParameterNotification(const MeetingParameter* param) override {}
void onSuspendParticipantsActivities() override {}
void onAICompanionActiveChangeNotice(bool isActive) override {}
```